The TLS check of `doctor`, the Claude Enterprise MCP tunnel client's diagnostic command, has two possible fixes when it fails. If a forward proxy on your network intercepts TLS, apply the fix for the error `certificate signed by unknown authority`. If no such proxy is in the path, check the firewall instead. This holds for both Helm and Docker Compose installs.